A code-migration agent appends to a progress log after each module it converts. By the third session the log runs to hundreds of lines, and the developer's handler returns all of it every time, ignoring an extra field it doesn't recognize.

That field belongs to the `view` command of the Claude memory tool, which shows either a directory's contents or a file's contents. For text files, a request may carry an optional `view_range`:

```json
{
  "command": "view",
  "path": "/memories/migration_log.txt",
  "view_range": [1, 10]
}
```

A pair of the form `[start_line, end_line]` asks for those lines, here 1 through 10. An end value of `-1` means the end of the file, so `[300, -1]` should return line 300 and everything after it. The range applies to text-file views only, and line numbering starts at 1.